**Q: I've written plenty of Claude prompts with instructions only. In which situations is it actually worth adding sample inputs and outputs?**

Three situations stand out. The first is capturing corner cases or edge scenarios, such as a sarcastic tweet that sounds positive but should be classified as negative. The second is defining a complex output format. If you need a specific JSON structure, an example displays that structure directly. The third is showing Claude exactly what "good" output looks like, for instance a meal plan with the organization and level of detail you want.

If your task involves any of these, include one or more input/output pairs in the prompt. The technique is called one-shot or multi-shot prompting.